**Creating, reading, changing and archiving service accounts in TypeScript**

Service accounts of an organization are created with POST /v1/organizations/service_accounts and listed with GET on that path, which yields a `BetaServiceAccountsPageCursor`. A single account is read with GET /v1/organizations/service_accounts/{service_account_id}, changed with POST on that path, and archived with POST to the path plus `/archive`. Those four non-list calls yield a `BetaServiceAccount`. The Anthropic TypeScript SDK names them `create`, `list`, `retrieve`, `update` and `archive`, as beta methods on `client.beta.organization.serviceAccounts`.

```ts
// client: SDK client; params: request parameters
client.beta.organization.serviceAccounts.archive(serviceAccountID, { ...params }); // -> BetaServiceAccount
client.beta.organization.serviceAccounts.list({ ...params });                      // -> BetaServiceAccountsPageCursor
```